Hunting by hand for every line that alters a `system` prompt, `tools` list, or prior message is one way to stop invalidating Claude `thinking` blocks. Claude Code can do that search and apply the fixes instead. The work has to happen in the repository where your Messages API requests are built, and it involves real, billed requests that go out only after you approve them. The tool for the job is the `preserved-thinking-migration` subcommand of the `claude-api` skill:

```text
/claude-api preserved-thinking-migration
```